**Q: I'm Primary Owner of our Claude Team org. Member exports are enabled, everyone else has "Export data", I don't. Why?**

That is expected behavior. On Claude Team and Enterprise plans, the "Export data" button isn't shown in a Primary Owner's personal settings.

Your export lives somewhere else and has a wider scope. Go to Organization settings > Data and privacy, where a Primary Owner exports the data of the whole organization. The button your colleagues see under Settings > Privacy covers only their own data, and it depends on the "Allow members to export their own data" setting that an owner turns on for the organization.